**Q: Can someone show me where the backup model goes in Python? I want `claude-opus-4-8` to step in if `claude-opus-5-5` declines.**

The backup goes on the client, and the primary model stays in the request. Client-side fallback (beta) in the Claude Python SDK uses `BetaRefusalFallbackMiddleware`, which takes a list of fallback models and is passed through the client's `middleware` argument:

```python
from anthropic import Anthropic, BetaRefusalFallbackMiddleware

client = Anthropic(
    middleware=[BetaRefusalFallbackMiddleware([{"model": "claude-opus-4-8"}])],
)

response = client.beta.messages.create(
    model="claude-opus-5-5",
    max_tokens=1024,
    messages=[{"role": "user", "content": "Explain how SQL injection is prevented."}],
)
print("Served by", response.model)
```

Both names are imported from `anthropic`. Use the beta method, `client.beta.messages.create`, since the middleware handles beta Messages calls. Afterward, `response.model` tells you which of the two models served the request.